**`server.extensionFiles.secretName`: Secret keys become files**

`server.extensionFiles.secretName` tells the server Helm chart for self-hosted Claude Managed Agents which Kubernetes Secret to mount. Every key in that Secret appears as a file under `/run/cma-server/extension-files/`, named after the key. This is how a chart install receives its HashiCorp Vault AppRole secret ID. Create the Secret in the server's namespace with a key such as `secret-id`, then point the Vault settings at the resulting file:

```yaml
secret_store:
  type: hashicorp_vault
  address: https://vault.internal:8200
  prefix: cma-server/prod/
  approle:
    role_id: <role-id>
    secret_id_file: /run/cma-server/extension-files/secret-id
```